An agent loop that exits whenever Claude stops calling tools can lose a result. Picture a four-minute test run answered as `running` on the Claude Messages API: Claude tells the user that the tests have started and finishes its turn. That is a form of waiting, and a loop that quits there never delivers the outcome. On another occasion Claude might signal the same pause through a call to `wait`. Code that covers both signals, and continues while any call is running, is what an async tool loop needs.